**Our office lives in Notion, and my partner prefers Canva. Can the plan-payroll recap land in one of those instead of an HTML page?**

Yes. The plan-payroll skill in Anthropic's Small Business plugin supports docx, md, notion and canva as stored output preferences, and the recap's content stays the same in each. With docx or md you get a DOCX or markdown file. For notion, Claude is told to create a page through the Notion connector at a named destination and never to overwrite. For canva, it makes a Canva Doc through the Canva connector: a new design on each run, named with the date, with tables turned into lists. Should Notion or Canva not be connected, the skill falls back to the visual HTML artifact and has Claude say that this is the reason.